**Our Go team built refusal fallback for Claude. Can the Ruby team copy their code line by line?**

*We'd like both services to handle refusals the same way, and translating the working Go version feels like the fastest route.*

Start from the Ruby SDK's own programs instead. The repository at `https://github.com/anthropics/anthropic-sdk-ruby` has runnable refusal-fallback examples under `examples/`, and they give the exact Ruby syntax for client-side middleware registration, fallback state and the server-side `fallbacks` param.

The same advice holds for Python, TypeScript, Java, Go, C# and PHP: fetch the example from that language's Anthropic SDK repository rather than translating another language's example. Rust is the only Anthropic SDK without refusal-fallback examples, although its repository ships other runnable programs.